A school district's bus-routing assistant has an admin screen with three controls for how Claude reasons, and dispatchers fiddle with them in the middle of conversations. The developer has to decide what to assume about repeat-prompt savings after each tweak.

The three controls map to the thinking type (`thinking.type`), the thinking budget (`budget_tokens`) and the top-level effort on the Claude API. All three belong to the prompt, so altering one between requests alters what prompt caching has stored. The exact damage varies: a type or budget change misses on messages, an effort change can miss on them, and whether tools and system prompt survive depends on the model. The safe planning rule is simpler. Count any change to one of the three as a full invalidation of the cache, and cost the next request as uncached.